**Q: If I start my Claude Code runner with `--lock-to-account`, nobody else can send sessions to that environment, correct?**

Not correct. `--lock-to-account` bounds which account's sessions a given host executes. It doesn't narrow who can dispatch into the environment. Claude Code self-hosted environments (public beta, Team and Enterprise plans) have no per-environment access control on dispatch, so any member of your Anthropic organization can still send sessions to the environment. The same holds for anyone the Claude Tag access setting admits, if an Owner routed Claude Tag channels there. Use the flag to control what a particular runner host picks up, and don't count on it as an access list for the environment.